**What is the main way an eval runner for a Claude app goes wrong? I assumed the risk was all in the test cases.**

Cases matter, but the harness, meaning the code around the model call, has its own central failure mode: conflation. It happens whenever something that did not come from the model lands in the same column as a real model result. An infrastructure error, a truncated response, a broken tool and a retry delay are typical examples.

Once the two are mixed, the eval blames or credits the model for something that belongs to the plumbing. Suppose a tool in your Claude agent breaks during a run and those attempts are logged as ordinary wrong answers. The score then reads as a capability gap, although the defect sits in the tool.